**Reminders in a task**

Reminders are a feature of Claude Desktop on third-party (3P) 20.12914.0 or later. In a task in the Claude tab, a user can ask Claude to remind them of something or to check on something later. Claude can also set a reminder for itself, for example to look again at work that's under way. When the set time comes, Claude Desktop sends the reminder into the same task, and Claude goes on working there even when the user is away.